The join button shows up in a research assistant's Linux lab app, but pressing it does nothing, and she has not yet told the program what code should run. The GTKmm example in the partner-built Zoom plugin (anthropics/knowledge-work-plugins) shows the wiring; GTKmm is the C++ wrapper for GTK. In the `MainWindow` constructor, the button's `signal_clicked()` signal is connected to a member function, which `sigc::mem_fun` binds to the window object through `*this`. Once connected, a click runs `on_join_clicked`, the private method where the example initializes the Zoom Video SDK and joins a session.

```cpp
m_joinButton = Gtk::make_managed<Gtk::Button>("Join Session");

m_joinButton->signal_clicked().connect(
    sigc::mem_fun(*this, &MainWindow::on_join_clicked));
```